**Q: As an admin, can I pull quiz scores and see what my team has been asking Claude in Claude Academy?**

You can't get either one. Org reports, the view that Claude Academy gives an organization of its members' learning, are limited to enrollment and completion data. For each member you see the courses they enrolled in, their status, an email address or Claude account ID, and three dates: when they enrolled, when they finished, and when they earned a badge. Questions members put to Claude are left out, and so are quiz scores, quiz attempts, and time spent. Downloading the report as a CSV doesn't expose what members asked Claude or those quiz and time details either.